Pipe syntax in a Claude Code hook matcher makes one hook trigger for several tools. A matcher is the field that filters which tools set off a hook. Anthropic's example for PostToolUse, the event that fires after a tool completes successfully, uses `Write|Edit` so that Prettier runs on any file Claude writes or edits.

```json
{
  "hooks": {
    "PostToolUse": [
      {
        "matcher": "Write|Edit",
        "hooks": [
          {
            "type": "command",
            "command": "prettier --write \"$CLAUDE_TOOL_INPUT_FILE_PATH\""
          }
        ]
      }
    ]
  }
}
```